A company runs several organizations beneath one parent organization, and Marcus, its IT administrator, wants to see which Artifacts those organizations own. He would like a list he can pull with a script.

The List Code Artifacts endpoint in the Code section of Anthropic's Compliance API gives him that list. It is a GET request:

```
GET /v1/compliance/apps/code/artifacts
```

The endpoint lists Artifacts owned by organizations under the parent organization, which matches the way Marcus's company is arranged. The path has no placeholder to fill in. The other three endpoints in the Code section, which download an Artifact's current content, download one version's content, or delete a Code Artifact, each take an `{artifact_id}` in the path and act on a single Artifact.